**Keeping a pricing agent off the web**

Suppose a proposal's prices must come from an internal rules sheet and never from a rival's published list price. In Claude Managed Agents, which is in beta, the way to get there is to make pricing a separate specialist agent and equip it with the rules file alone. Because every agent on a coordinator's `multiagent` roster has its own model, prompt and toolset, the pricer can lack web access while a teammate has it. The Claude Cookbook sales-proposal recipe applies this technique, scoping tools per role, to its pricing modeler.